Every purchase at a mid-sized architecture firm passes through one in-house approval tool, where managers click yes or no. The finance systems engineer who maintains it has a question: when an employee wants to be allowed to spend more on Claude, can that decision happen in the same place as everything else?

For a Claude Enterprise organization, the Claude Enterprise Admin API makes this possible. Admins can manage member spend limits through it, and they can approve or deny requests for higher limits. Anthropic gives the purpose directly: admins can connect their own approval tools. The engineer can therefore wire the firm's tool to the Admin API so that a manager's decision is sent on as an approval or a denial. The connection needs an Admin API key with the spend limits scopes, which the organization's Primary Owner creates. These features are generally available.